**Q: I'm building a nightly dependency audit on the Claude Agent SDK that should flag only packages added or changed since yesterday. I tend to avoid stateful sessions. Can't I just pass yesterday's reply into a new session?**

Yesterday's reply won't hold enough. To spot added or changed packages, the audit checks against the full inventory that the reviewer read last time, and most of that inventory never entered the reply. Passing it forward yourself would mean serializing everything the reviewer observed, which is the work that resuming saves. Use a resumed session here, via `ClaudeAgentOptions(resume=...)` in Python, as for any job that compares against everything the last pass saw. Feeding prior findings into a fresh session fits only when the reported findings are all the job needs.